Salesforce Development is a plugin in the Claude marketplace. Its listing calls it "the foundation plugin for building apps and agents on the Salesforce Platform." The plugin covers six areas of work: metadata authoring, Apex, deploy and retrieve operations with safety gates, security review, reporting, and discovery of what is installed in an org compared with what is available to it.